On Monday morning, Diego's help desk fills with tickets saying that Claude Code closes as soon as it is launched. The reports come from Windows laptops and a few freshly imaged Linux workstations. A new company policy for Claude Code went out over the weekend.

That policy requires Bash sandboxing, the feature that limits where Claude's shell commands can write and which hosts they can reach. It sets two keys in managed settings:

```json
{
  "sandbox": {
    "enabled": true,
    "failIfUnavailable": true
  }
}
```

With both set to `true`, Claude Code exits at startup on native Windows, where sandboxing runs only in WSL2. It also exits on Linux or WSL2 computers that lack either `bubblewrap` or `socat`.

Diego can fix the Linux machines by installing both packages. The Windows users can move to WSL2, or the policy can skip their computers. This preparation belongs before the policy is deployed.